**Q: I noticed a tool starting with "Role_1" in the Yardi Matrix plugin for Claude. That's just a single odd one, isn't it?**

There are five of them. The Yardi Matrix listing in the Claude marketplace ends its tool list with these names, all sharing the `Role_1` prefix:

```
Role_1_Distressed_Asset
Role_1_GSE_Loan_Watch
Role_1_Late_Cycle_Construction
Role_1_Low_DSCR_Identifier
Role_1_Maturing_Loans_Next_2yr
```

Their names refer to distressed assets, GSE loans, late-cycle construction, low DSCR and maturing loans, the last with the suffix `Next_2yr`. The listing does not explain what the prefix stands for or describe the five tools individually. They appear in addition to lowercase tools on similar subjects, such as `find_distressed_assets` and `loan_maturity_analysis`.